# Field glossary: spend data on Managed Agents sessions, threads and events

These terms belong to session budgets in Claude Managed Agents, a beta feature behind the header `managed-agents-2026-04-01`. Names are given in their JSON form. Java and PHP use forms such as `usage.listCost`, and C# and Go use forms such as `Usage.ListCost`.

**`budget` (session object).** The cap set on the session, holding `max_list_cost`, whose amount is in US cents.

**`usage.list_cost` (session object).** What the session has consumed so far, priced at public list rates. The budget is enforced against the session-level cost. When the session is paused at `budget_reached`, this field sits at `max_list_cost` or a fraction beyond it, because the request that crossed the cap ran to completion first.

**`usage.active_seconds` (session object).** The running time on which runtime cost is priced. When concurrent threads are active at the same moment, that overlapping time is counted once.

**`usage` (thread retrieval response).** Each thread has its own `list_cost` and `active_seconds`. Thread figures are rounded separately and leave out the session's running-time cost, so adding them up does not give exactly the session's `list_cost`.

**`session.usage` (event).** A snapshot of cumulative usage. It contains token totals, `list_cost`, `active_seconds`, the `server_tool_use` request counts, and `budget` when the session has one.

**`web_search_requests` (inside `server_tool_use`).** The number of web searches. Each request is priced into list cost, at $10 USD per 1,000 searches.

**`web_fetch_requests` (inside `server_tool_use`).** Reads `0`. Web fetch requests have no per-request charge and are not metered, so the zero says nothing about whether the agent fetched pages.